To state a report's conclusion on the stock, Anthropic's initiating-coverage skill (equity-research plugin, `anthropics/financial-services`) allots 300-500 words. In that space the draft gives the final recommendation and a price target with upside %, then lists key catalysts with timeframes and the main risks to the target. The Task 5 report assembly workflow names this synthesis piece Price Target & Recommendation.